**One key per API?**

*Building a Claude Enterprise dashboard: usage reports plus per-member spend limits. Two APIs, so two keys?*

One is enough. An Enterprise Admin API key isn't tied to a single API, and it can carry scopes (the permissions selected for the key) from several APIs at once.

Your dashboard needs this pair on the same key:

* `read:analytics`, for engagement, adoption, cost and usage reports from the Claude Enterprise Analytics API, and for token usage and cost reports from the Usage and Cost Analytics API
* `read:spend_limits`, for the limit that applies to each member and for members' increase requests in the Spend Limits API

The primary owner is the person who can select both, since an organization owner is limited to Compliance API scopes.